**After answering a call on a stopped thread**

What comes next, once you answer a waiting call on a thread that idled with `requires_action` after a stop, depends on the stop. In Claude Managed Agents (beta) with async tools, a non-budget stop lets the agent carry on after an answer or a message. Its reason never appears on a later idle event, and if the thread is a subagent's, it isn't terminated. At the budget, your answer leads to the script either continuing or being ended by the server. When the last open script is gone, the idle event reports `budget_reached`.